**`workflow_run_id` across SDK languages**

The `workflow_run_id` field appears on every `workflow_run.*` event in Claude Managed Agents (beta) and holds an ID such as `wrun_01J8XkN5uT3vHpLqRfWdY2` for one workflow run, an execution of an agent-written program. Java spells it `workflowRunId`, PHP `workflowRunID`, and C# and Go `WorkflowRunID`. It is empty in one case only, a `workflow_run.error` for which no run was created: `null` in JSON, `None` in Python and Rust, `nil` in Ruby, `Optional.empty()` in Java, `""` in Go.